A customer's customers are out of reach. Say you serve Claude to a software firm, and the firm in turn serves Claude to several clients through its own product. The firm, as your direct customer, may qualify to have its safety data kept in your bucket or its own. Its clients have no way to obtain that through you. This limit is part of Enterprise Frontier Safeguards (EFS) for customer traffic, which is in beta.